A knowledge-capturing system must involve less friction than the discipline it replaces, so it should be built ahead of need, with painful lessons documented and forgettable tasks automated. Autonomy, meanwhile, should grow by single steps from a supervised start, under the rule "graduate trust with evidence, not hope." Both recommendations for people beginning their first serious Claude Code project come from Twilio's Michael Carpenter, who built the Feature Factory and calls the knowledge system a flywheel.